`results_url` on a Claude API Message Batch object points to a `.jsonl` file containing the results of the batch's requests. The beta `BetaMessageBatch` type defines it as a string or null, and it is specified only once processing ends. The order of results in the file is not guaranteed to follow the order of the requests. To pair them, use `custom_id`, the developer-provided ID that is unique for each request within the batch.